**Q: Hi! I'm following along with the Claude course on Vertex AI and want to write my own test file by hand. What structure should it have so it matches the lesson?**

Use a JSON array of objects, where every object has a `"task"` property describing what Claude should accomplish. That is the evaluation dataset format in the prompt evaluation example of the Claude Academy course "Claude with Google Cloud's Vertex AI". A one-entry version looks like this:

```json
[
    {
        "task": "Create a Python function to extract the AWS account ID from an ARN"
    }
]
```

Add one object per test case. Since the prompt under test in that course produces Python code, JSON configuration files or regular expressions for AWS use cases, each task description should call for one of those three outputs.